**"`<model>` is temporarily unavailable, so auto mode cannot determine the safety of `<tool>`"**

This Claude Code message comes from auto mode, a permission mode that uses a model, the classifier, to classify actions. Its full text is:

```text
<model> is temporarily unavailable, so auto mode cannot determine the safety of <tool> right now. Wait a moment and then try this action again.
```

It means that the classifier model was unavailable and couldn't produce a decision. Without a decision, auto mode didn't approve the action automatically.